**Q: We're in Europe on Bedrock and Claude Code keeps defaulting to Opus 5.5, though I read that 5.6 is the default. What gives?**

On the Amazon Bedrock Invoke API, Claude Code can stay on an older model version under a regional inference profile prefix. With an EU or Asia Pacific prefix, Opus 5.5 remains the default until your account lists Opus 5.6 under a regional prefix. Sonnet follows the same rule separately: Sonnet 4.5 stays until Sonnet 5.6 is listed that way.

If you see the message `<model> would run outside your AWS region`, it means the session is using an older version. Requests can still go to a `global.` inference profile in some cases, so pin a model ID to control the prefix in terminal sessions.